A security director at a logistics firm has watched developers adopt an AI coding tool faster than her team can write rules for it. She wants one document that explains what could go wrong and how to contain it. "The enterprise guide to securing coding agents," published on claude.com and dated November 23, 2026, is written for her position: it explains how security and technical leaders can understand and bound risk as they scale Claude Code. Its first two chapters scope the risk, covering requirements for AI providers and four agentic risks. The next three bound the risk through defensive layers and centrally managed controls. The intended readers are organizations on Claude Team and Enterprise plans. If her firm reaches Claude through a cloud provider such as AWS, Google Cloud, or Microsoft Azure, the guide says the same principles and local controls apply.